**Spacing, radii and buttons in the Canopy build plan**

Canopy's build plan, held in Anthropic's archived riv2025-long-horizon-coding-agent-demo repository, uses a 4px base spacing unit for the JIRA-like app, with standard steps of 8, 12, 16, 24 and 32px. Border radii come in three sizes: 4px (small), 8px (medium, for cards and dropdowns) and 12px (large, for modals). Buttons have primary, secondary, ghost, danger and disabled styles. Their default height is 36px, with 32px for small buttons and 40px for large ones.